Lena does data engineering on a Linux workstation and likes to wipe out whole words while rewriting a prompt. In Claude Code, pressing Ctrl+Backspace removes just one letter, so she ends up holding Backspace down and overshooting.

The cause can be her terminal sending `^H` for Ctrl+Backspace. On macOS and Linux, Claude Code reads `^H` as plain Backspace, so the keystroke loses its word-deleting meaning. When that is what her terminal does, the remedy is an environment variable set to `1`:

```
CLAUDE_CODE_BS_AS_CTRL_BACKSPACE=1
```

This fix is for macOS and Linux terminals that send `^H` for Ctrl+Backspace. Windows users with the reverse trouble, where plain Backspace arrives as `^H` and deletes an entire word, set the same variable to `0` instead.